**What t09 and t12 did not check in the support-desk eval**

Passing t09 and t12 required only that the reply contain error code E42 and the fix, the support-desk as-tool plan in Anthropic's single-agent-loop-kit observed on 2026-10-09. No task directly graded three prompt rules: treating WARN lines as informational, keeping to five sentences, and leaving out pasted log lines. The plan's break map listed "none" for those rules under lost rules. All three live in the diagnostics subagent's prompt, `diagnostics.md:3-5`.